**Scrapping a planned signing service**

An ear-training app has Claude synthesize short practice tones as WAV files, and its developer has set aside a week to build a service that marks each clip's origin. That service is unnecessary. On the Claude API, image, video, and audio files that Claude produces in the code execution tool's sandbox carry C2PA Content Credentials, a signed manifest inside the file's metadata. Two conditions apply: the format must be supported, as WAV is, and the file must be downloaded through the Files API.

There is nothing to switch on. The request and the response handling stay as they are, and the ordinary Python SDK download delivers the signed file:

```python
# file_id comes from the code execution tool result
file_metadata = client.files.retrieve_metadata(file_id)
file_content = client.files.download(file_id)
file_content.write_to_file(file_metadata.filename)
```